Marisol runs a small online pottery shop and does much of her planning in Claude. She wants to learn why her site gets few visitors from search, and she wonders whether one add-on could cover the different kinds of research involved. The Claude marketplace lists a plugin called Ubersuggest at claude.com/marketplace/plugins/ubersuggest-by-neil-patel. Its listing describes it as "Keyword research, competitor analysis, backlinks, site audits and AI search visibility — powered by Ubersuggest." Those five areas match her questions: what shoppers search for, which sites compete with hers, who links to a site, what technical issues her pages have, and how her brand appears in AI assistant answers. To get it, she uses the "Add to Claude" button on the listing page and connects her Ubersuggest account.